**`slack_channels.retrieve` with inherited values (Python)**

`client.beta.organization.claude_tag.slack_channels.retrieve` reads one Slack channel by its `slch_` ID. Passing `include_inherited=True` returns the Claude Tag settings that apply in that channel, combined from the channel, its workspace and the Slack defaults.

```python
client = anthropic.Anthropic()

channel = client.beta.organization.claude_tag.slack_channels.retrieve(
    "slch_011CZkZmRt4vNq8sHbYw2KdX",
    include_inherited=True,
)

print(channel.settings.instructions)
```

The parameter is spelled `includeInherited` in Java and PHP and `IncludeInherited` in C# and Go. The Claude Tag API is a beta for Claude Enterprise organizations only.